**Update Bundle Repositories and access that reads do not show**

Update Bundle Repositories is the Claude Tag beta organization API endpoint that replaces the GitHub repositories a Bundle grants Claude.

```
POST /v1/organizations/claude_tag/bundles/{bundle_id}/repositories
```

A read of a Bundle's repositories does not return access to a personal account's repositories or access that Claude's GitHub App cannot use now. The update leaves such unreturned access as it is, with one exception: adding `owner/*` removes access to a repository that Claude's GitHub App no longer reaches in that GitHub organization.